**Preparing your computer so your phone can launch sessions on it**

Before a phone or browser can begin a fresh Claude Code session on your computer, the computer has to offer a folder. With the Claude Desktop app, choose **Continue and start new sessions** or **Only start new sessions** in the Remote Control dropdown, and keep Desktop open. Check that the folder is in the **Folders** list in settings; adding it marks it as trusted, so add only folders you trust. If no dropdown appears, or you prefer the terminal, keep `claude remote-control` running inside the folder. Either route sets up Claude Code's Remote Control feature for new sessions.